**Is Claude Opus 4.7 still supported, or has it been shut off? I have a service pinned to it.**

Your service will keep working. Claude Opus 4.7 is still available, and its lifecycle status is "Active (legacy)". Legacy here means that it can still be called but is no longer the current model in the Opus family. That role now belongs to Claude Opus 5.6, and Anthropic suggests that Opus 4.7 users consider migrating to it. Anthropic publishes a migration guide for Claude Opus 5.6 that covers what changes when you move from Claude Opus 4.7, which is the place to start when you plan the switch.